A data analyst who enjoys contest combinatorics writes a script that finds the best value of a problem by exhaustive search for n = 2 through 8. A straight line fits the seven numbers poorly, and he cannot guess what the optimal arrangement looks like.

One of the math-olympiad skill's construction patterns, "When brute-force reveals √n", addresses this case. It is in `known_constructions.md` in the GitHub repository anthropics/claude-plugins-official. The test is to compare two fits to the sequence from n=2..8: `an + b` and `an + b√n + c`. If the second fits better, the pattern says the optimal structure has √n-sized blocks. The next step is to look for a construction parameterized by k in which k=√n balances two competing costs. The example given is k things each of size n/k: the count grows with k while the size shrinks, and the two are equal at k=√n.